Firmware tickets at a smart-thermostat maker go to a coding agent on Claude Opus 5.5. The lead wonders what it would cost, and gain, to let the agent ask an even stronger model for a second opinion.

That is the advisor tool on Claude Platform, a beta feature added to the request so that the executor (the model running the loop) can escalate. Anthropic measured one pairing that consulted often: Claude Opus 5.5 at `high` effort with a Claude Fable 5.1 advisor, on an internal agentic-coding benchmark. It scored 90.1% at $2.92 per attempt, about 2.1 times the cost of the executor alone at the same effort. The gain was 1.7 points, at the edge of run-to-run noise, and it landed about on Opus 5.5's own effort curve. The advisor bought roughly what more effort does, so the team should sweep effort on its own tickets first.